# Questions and answers: the Zoom plugin's Video SDK Linux runbook

**What is this runbook?**
It is the Video SDK Linux 5-Minute Preflight Runbook, a file named `RUNBOOK.md` under `skills/video-sdk/linux/` in the partner-built Zoom plugin of Anthropic's knowledge-work-plugins GitHub repository.

**When should a developer use it?**
Its opening instruction is "Use this before deep debugging." It applies to Zoom Video SDK integrations on Linux.

**Does the skill require it?**
No. The skill's entrypoint is `SKILL.md`, and the runbook is a recommended operational convention.

**In what order does it proceed?**
Five confirmations come first: the integration surface, the required credentials, the lifecycle order, event/state handling, and cleanup plus upgrade posture. Quick probes follow as the sixth part and a fast decision tree as the seventh. The eighth and last part, source checkpoints, lists official Zoom docs and raw docs in the repo.

**What do the quick probes test?**
There are three. The first checks that token issuance and the join flow succeed once end-to-end. The second checks that publish-subscribe operations for audio and video complete with the expected callbacks. The third checks that an app can leave and rejoin without leaking listener or stream state.

**How do the probes differ from the decision tree?**
Each probe states an outcome that a working integration should show. The decision tree starts from a failure symptom, such as a join that fails immediately, and names its likely causes.